# The layout of the Claude Tag admin page

Once Claude Tag (Claude working in a team's Slack channels, on Team and Enterprise plans) has been launched, it is administered at `claude.ai/admin-settings/claude-tag`. The page has two levels. At the top are organization-wide settings, among them **Enable Claude Tag in Slack**, **Direct messages**, and **Model**. Beneath those is **Claude's access**, which holds what Claude can reach and is divided into five tabs.

**Bundles** is the first. A bundle is a named set of connectors, repositories, domains, plugins, and instructions that an admin adds to more than one place.

**Claude's connectors** shows every service Claude connects to, the credentials for that service, and where Claude may use each one. Clicking **Add** on this tab connects a tool. The tab also leads to the **GitHub** page, where further repositories are granted.

**Personal connectors** concerns a different kind of access: members' own claude.ai connectors, which Claude can use for that member's requests in a channel. The tab covers what Claude holds for review when it uses them. Requiring review of personal connector results is available on the Enterprise plan.

**Skills and plugins** contains the skills and plugins Claude uses anywhere in Slack.

**Channels** is organized from broad to narrow. It starts with **Slack**, whose page changes how Claude works in every workspace and channel, and then lists each connected workspace with its channel rules and channels. Selecting a workspace or a channel changes Claude in that one place only. Each level inherits what is set above it. Instructions and access set lower down add to the inherited ones, while a model set lower down replaces the inherited model.